While comparing AI vendors, a procurement manager at an insurance brokerage writes down a question that feature lists rarely answer: if the output is not good enough, who at the vendor helps?

Among the testimonials on Anthropic's customer support solutions page, one speaks to this. Nhung Ho, a Vice President of AI, said: "Anthropic provides exceptional support, giving us direct access to expert researchers who help us get the most out of Claude." Ho linked that access to results, adding: "Our close partnership has been instrumental in pushing output quality for our customers." The statement describes the relationship that Ho's company has with Anthropic. The procurement manager can record it as one customer's account and use the page's "Contact sales" button to ask what her own company would receive.